A quiz-practice app lets Claude browse study sites, but many pages print the answer key at the bottom. The developer wants answers blanked out of the page text before Claude reads it.

With the beta browser toolset in Anthropic's Python SDK, she overrides `execute` on her driver. Code after the parent's `execute` call receives the result and may change it:

```python
class NoAnswersBrowser(MyBrowser):
    def execute(self, context, name, input):
        result = super().execute(context, name, input)
        return redact(result) if name == "get_page_text" else result
```

`redact` is her own function, and `MyBrowser` her driver class. When a call shouldn't go through at all, she raises `ToolError` from the override to refuse it; in the TypeScript SDK she would throw it. Because the override makes the SDK treat every member (browser action) as implemented, she disables the ones her driver lacks with `configs`.